# How to move a TypeScript or JavaScript project to the Claude Agent SDK

These steps apply to a project that depends on `@anthropic-ai/claude-code`, the npm package of the Claude Code SDK, which has been renamed the Claude Agent SDK.

**Step 1. Remove the old package.**

```bash
npm uninstall @anthropic-ai/claude-code
```

**Step 2. Add its replacement.**

```bash
npm install @anthropic-ai/claude-agent-sdk
```

**Step 3. Repoint every import.** Find each file that imports from the old package and change the module path. In the example below, the imported names `query`, `tool` and `createSdkMcpServer` stay as they were, and only the string after `from` differs.

```typescript
// Before
import { query, tool, createSdkMcpServer } from "@anthropic-ai/claude-code";

// After
import { query, tool, createSdkMcpServer } from "@anthropic-ai/claude-agent-sdk";
```

**Step 4. Check `package.json`.** Open the file and look for a remaining `@anthropic-ai/claude-code` entry. If one is there, replace it with `@anthropic-ai/claude-agent-sdk`, and change the version range in the same edit. An entry at `"^0.0.42"`, for example, would become `"^0.3.0"`.

**Step 5. Go through the breaking changes.** Make whatever code edits they call for. One of them concerns the system prompt, the standing instructions that the model receives. The v0.0.x releases applied Claude Code's system prompt by default, whereas the Claude Agent SDK has applied a minimal system prompt by default since v0.1.0. Any `query()` call that depended on the earlier default has to ask for Claude Code's preset explicitly.